A novelist keeps her character biographies and world history in a Claude project, and that works well for chats about the book. She also has a step-by-step method for line editing that she wants to use on essays, grant applications, and letters, far outside that one workspace.

Projects and skills serve these two needs differently. A project provides static background knowledge that is always loaded when a chat starts within it. That suits the biographies, which matter in every conversation about the novel.

A skill is a folder of instructions, scripts, and resources that provides a specialized procedure. It activates dynamically when needed and works everywhere across Claude. Her editing method belongs in a skill, so it loads when she asks for a line edit, whichever piece she is working on. Skills require code execution to be enabled.